**The Claude Academy enrollments request worked yesterday and now returns 401. Nothing in my code changed. Where do I look?**

Start with the key. `GET /v1/organizations/academy/enrollments` in the Admin API answers 401 in three situations: the key was disabled or deleted, only part of the key was sent, or the key isn't an Enterprise Admin API key. With unchanged code, find out whether someone disabled or deleted the key, then compare the value your job sends with the complete key in case it was cut short. If the key was swapped recently, confirm its type too, because a Console Admin API key or a Developer API key doesn't work for Claude Academy enrollments. The fix in all three cases is to send the whole of an active Enterprise Admin API key.